**Q: Claude signup shows "Error sending code. Double check your phone number." I've checked it and it's right. Should I just keep retrying?**

Switch numbers instead. When the message "Error sending code. Double check your phone number." appears during Claude account phone verification, you need to try a different phone number to verify the account. The same advice applies if there's no error but the texted code still hasn't arrived after you reentered your number. Choose a replacement that is from one of Claude's supported locations and can receive texts. VoIP numbers, Google Voice, app-created numbers and landlines are not accepted.